`user.interrupt` acts on whole threads in a Claude Managed Agents session with async tools (beta, header `managed-agents-2026-04-01`). For each thread that the event reaches, every open script ends and the open calls are closed. It doesn't pick out a single script, so its scope is set by which threads it reaches.